Samir, head of legal at a manufacturer, ran a check of the company's AI rules on Friday and left before reading the findings. On Monday he notices that the recorded date of the last check has not moved.

That is by design in the policy-monitor skill of Anthropic's claude-for-legal repository (ai-governance-legal plugin). It tells Claude not to update `Last policy sweep` or `gaps_found` in the plugin's CLAUDE.md config until a human acknowledges the results, with words such as "sweep acknowledged" or "results reviewed". An earlier stamp would let an unreviewed sweep silently roll forward and suppress the next sweep's attention to the same gaps. Once Samir acknowledges, the config gets two values:

```
Last policy sweep: [date of acknowledgment]
gaps_found: [N]
```

Here N is the number of REQUIRED gaps (policy misrepresents practice) plus ADVISABLE gaps (policy silent) found in that sweep.